# What "Direct" Means for a Claude API Server Tool

The word "direct" appears in several places around Claude's server tools, the tools that the API executes without help from your code. It always describes who makes the call.

## A kind of caller

A tool definition's `allowed_callers` field admits two kinds of caller. The value `"direct"` means that Claude calls the tool itself. A value such as `"code_execution_20260120"` means that the call comes from inside a code execution container. A tool may permit either kind or both.

## A switch for dynamic filtering

The `_20260209` and later versions of web search and web fetch apply dynamic filters to results using internal code execution. Limiting the tool to direct calls bypasses that step:

```json
{
  "type": "web_search_20260209",
  "name": "web_search",
  "allowed_callers": ["direct"]
}
```

Dynamic filtering is now off. This setting is how the newer versions are used with Zero Data Retention (ZDR), for which they are not eligible by default. It does not govern other parties: when web fetch retrieves a page, the site's publisher might keep parameters passed to the URL.

## A streaming pattern

A directly called tool has a familiar shape in a streamed response. Its `server_tool_use` block, the record of the call, travels in the ordinary server-sent events (SSE) flow and looks like a client `tool_use` block:

1. A `content_block_start` event opens the block.
2. `input_json_delta` events carry the input.

The result is handled differently. A block such as `web_search_tool_result` shows up complete in a single `content_block_start` event, with no deltas, so a handler can read it immediately. Where a tool uses its own event names, that tool's page documents them.